# Worked example: bytes per frame in a Zoom raw video capture

The partner-built Zoom plugin in Anthropic's knowledge-work-plugins repository shows how to save raw frames from the Zoom Video SDK on Windows. Its `StartCapture` function creates one file per user, named `video_<username>.yuv`, and asks that user's `IZoomVideoSDKRawDataPipe`, obtained from `user->GetVideoPipe()`, for 720p video with `pipe->subscribe(ZoomVideoSDKResolution_720P, capture)`. The pipe is kept only when the call returns `ZoomVideoSDKErrors_Success`; otherwise the capture object is deleted and dropped from its map. This example works out how much one 1280×720 frame adds to the file.

The frames are YUV420 in the I420 planar layout, which stores three planes in sequence.

- **Y, luminance or brightness.** This plane has full resolution, so its size is width × height: 1280 × 720 = 921,600 bytes.
- **U, blue-difference chrominance.** At quarter resolution the size is (width/2) × (height/2): 640 × 360 = 230,400 bytes.
- **V, red-difference chrominance.** The same quarter resolution gives another 230,400 bytes.

Adding the planes gives 921,600 + 230,400 + 230,400 = 1,382,400 bytes, or about 1.3 MB. The shortcut width × height × 1.5 produces the same number.

The calculation carries over to other resolutions. For 1080p (1920×1080), Y needs 2,073,600 bytes and U and V need 518,400 each, for a total of 3,110,400 bytes. For 360p (640×360), Y needs 230,400 bytes and U and V need 57,600 each, which comes to 345,600 bytes.